**Federation rules and Okta service apps: one each**

A federation rule in Workload Identity Federation matches incoming identity tokens and targets an Anthropic service account for access to the Claude API. With Okta as the provider, each service app should get a rule of its own. Avoid sharing a single rule across apps. This practice is part of keeping every rule's `match` block at the narrowest scope that fits the use case.